**How can I tell which tools Claude can reach from the Slack channel I'm in?**

Ask it in the channel:

```
@Claude what can you access from this channel?
```

Claude Tag, which is Claude in Slack, shows you the connections that the channel has. A connection is a tool that an admin linked for the channel, and each one adds a category of work. GitHub, for example, adds fixing bugs, opening pull requests and following CI, while a data warehouse such as Snowflake adds answering data questions with charts. If the work you have in mind depends on a connection that isn't listed, an admin can add it.